**The `/slack_workspaces` endpoints of the Claude Tag API**

Three `/slack_workspaces` requests work on Slack workspaces in the Claude Tag API, which is in beta and available on a Claude Enterprise plan. Their paths start with `https://api.anthropic.com/v1/organizations/claude_tag`.

| Request | Effect |
| :- | :- |
| `GET /slack_workspaces` | Lists your workspaces |
| `GET /slack_workspaces/{id}` | Reads a workspace's settings |
| `POST /slack_workspaces/{id}` | Changes a workspace's settings, which its channels inherit |